Code that already gives an agent access to a GitHub repository needs no change to pick up that repository's skills in the Claude Managed Agents beta. Those skills load without review, which makes trusting the repository a precondition. The request is the ordinary mount, made here in Python through `client.beta.sessions.create` with a `github_repository` resource:

```python
repo_resource = {
    "type": "github_repository",
    "url": "https://github.com/org/repo",
    "mount_path": "/workspace/repo",
    "authorization_token": "ghp_your_github_token",
}

session = client.beta.sessions.create(
    agent=agent.id,
    environment_id=environment.id,
    resources=[repo_resource],
)
```